# Questions and answers: the tools and content of Lloyd

**What is Lloyd, and who can use it?**
It is a Claude marketplace plugin from The L Suite that supplies in-house counsel insights. Only members of The L Suite have access to it.

**How many tools does Lloyd offer?**
Two. One is named `get_peer_insights` and the other is named `find_vendors`.

**How much feedback on vendors and outside counsel is included?**
The L Suite reports 10,000 pieces of outside counsel and vendor feedback, a single figure covering both, and calls that feedback unbiased.

**Does the knowledge include video?**
Yes, by The L Suite's account, the knowledge available through Lloyd takes in 2,000+ hours of video content.

**What about written material?**
The L Suite counts 300+ playbooks and 3,000 shared documents/artifacts. It also cites 2,000+ annual discussion threads.

**Why does "2,000+" appear twice?**
That number is attached to two different things. In one case it measures discussion threads per year, and in the other it measures hours of video.

**Whose figures are these?**
Each count is The L Suite's own statement about its plugin. The table below gathers them.

| Content type | Amount stated by The L Suite |
|---|---|
| Annual discussion threads | 2,000+ |
| Playbooks | 300+ |
| Shared documents/artifacts | 3,000 |
| Hours of video content | 2,000+ |
| Pieces of outside counsel and vendor feedback | 10,000 |